Just one kind of subagent appears in a Contract Reasoning run, and a plain typed Agent call is what starts it. The overall flow belongs to the session the user talks to, while the primary sweep uses toolless `claude -p` extractions. The single subagent role in this skill, part of Anthropic's Claude for Healthcare plugin (experimental), goes to the reader agents, which read contract documents that the sweep left unfinished.